A stacked area chart of revenue by product, a stacked bar chart of revenue by geography, a heatmap of DCF (discounted cash flow) sensitivity and a valuation football field are the four charts that must be present among 25-35 openable Task 4 files, together with a chart index. A failure on this or any other input check means halting to finish the missing task. The requirement comes from Task 5 of the initiating-coverage skill in Anthropic's financial-services repository.